Revenue, EBITDA, share price and similar raw inputs are the only figures allowed to sit in a comps sheet, a peer comparison spreadsheet, as hardcoded numbers. Every one of them needs a cell comment that names its origin. That pairing of restriction and documentation is a rule of the comps-analysis skill, which Anthropic publishes in the anthropics/financial-services repository to teach Claude comparable company analysis.